A square Instagram post usually has 1-2 image slots, but a carousel or product grid can have 5+, and each one needs a photo. Claude is told to list those slots one by one under names like `Header_Image` or `Product1_Image` instead of lumping them together as "product images." For Canva Pro/Teams accounts the method is to count each distinct image rectangle in the template. For Canva Enterprise accounts the names come from `dataset[].label` in the response to `GET /v1/brand-templates/{id}`. This rule opens the asset inventory stage of canva-creator, a skill in Anthropic's small-business plugin.